Summarization, creation and multi-step actions are the kinds of work that Claude can do in Atlassian apps, according to the Atlassian listing in the Claude marketplace. The access involved reaches Jira, Confluence, Loom, Bitbucket and more, and the listing calls it secure and permission-aware. The server providing this access is Atlassian's Rovo MCP Server, offered to Claude users as the Atlassian connector.